**Does Ramp Router show what we're spending on AI?**

Yes, according to its Claude Marketplace listing. Ramp Router, an AI router powered by Claude that connects businesses to leading AI models through one endpoint, is described as giving teams a clearer view of AI usage and spend. Two things are visible: which models are being used, and what that usage costs. The listing gives the purpose as helping teams identify opportunities to optimize. This reporting sits alongside Ramp Router's routing, which sends requests to models that meet a task's performance needs at the right cost.